Two older models power a bike-share rebalancing tool: Claude Opus 4.5 and Claude Haiku 4.5. The tool checks dock counts, reasons about them, then routes a van. Its developer is porting it to Microsoft Foundry (hosted on Azure) and wants to know which older model can still reason between lookups there.

Reasoning between tool calls is interleaved thinking. On Microsoft Foundry (hosted on Azure), its beta through the Messages API covers exactly one model, Claude Haiku 4.5. Claude Opus 4.5 is not listed for this hosting.

For Claude Haiku 4.5, the developer uses extended thinking together with the beta header `interleaved-thinking-2025-05-14`. The model interleaves only with that pair, and extended thinking is deprecated. For the work that Claude Opus 4.5 handled, Claude Opus 5.5, Claude Opus 5 and Claude Opus 4.8 have interleaved thinking available on this hosting, on by default as part of adaptive thinking.